The head of a two-person research shop does the final read of every note herself. She wants a fixed list of sourcing checks so that nothing depends on her memory late in the evening.

She can find one in the earnings-analysis skill, which belongs to the earnings-reviewer agent plugin in Anthropic's GitHub repository anthropics/financial-services. The skill requires a "Sources" section at the end of each earnings update, listing all materials with URLs. Its verification checklist asks that every figure have a source with a specific document and date, and every table a document reference. It further requires that the beat/miss analysis (results versus estimates) cite the consensus source with a date, that guidance changes cite both current and prior guidance sources, and that key statistics have footnotes. All URLs must be clickable hyperlinks, not plain text, and all SEC filings must link to the EDGAR viewer.